**Will my October web search numbers be corrected too?**

*I heard `web_search_count` was undercounting in the Claude Enterprise Analytics API. I'm about to re-export a full quarter.*

Save yourself most of that export. The fix, reported live on November 23, 2026, applied to data for November 17, 2026 (UTC) and later, and earlier days weren't recounted. October stays as it was.

The problem was in List User Activity: the top-level `web_search_count` didn't count every search tool that Claude uses in chats, so some searches were left out. After the fix it included them and could be higher, with most added searches coming from Chat and Cowork unified. Re-pull from November 17 onward, because counts you already stored for those days can change.